# Worked example: how spend limits behave after the Claude Enterprise seat migration

A company on Claude Enterprise has Standard and Premium seats. Anthropic is retiring both in favor of one Claude Enterprise seat, with usage billed at API sticker price. Before the migration date, an Owner opens Organization settings → Usage and finds these limits:

| Limit | Amount | Counts today | Counts after migration |
|---|---|---|---|
| Organization | $10,000 | Usage credits | All consumption |
| Dana | $0 | Usage credits | All of Dana's usage |
| Ravi | $1 | Usage credits | All of Ravi's usage |

Usage credits appear in settings as "extra usage". The amounts carry over unchanged, but each will measure more.

**Organization.** The $10,000 becomes the hard ceiling on everything the company consumes, and all users lose access if it is hit. The Owner decides whether that figure is enough and raises it before migration if not. Had a previous admin set the limit to $0, that value would persist and could lock out every user immediately. This is why the org-level limit is the first thing to inspect when access disappears unexpectedly.

**Dana.** Left alone, her $0 limit blocks her right after migration.

**Ravi.** His $1 limit does not have the same immediate effect, but he can be blocked soon after.

The Owner raises both entries under Spend limits by user so that each covers the person's full usage. Two checks remain in the same review. Group spend limits also stay in place and will apply to all usage, so the Owner goes through them next. Finally, the Owner looks at any spend limit set for the usage-based seat type.